# How to watch a Claude Code mod load in the debug log

These steps confirm that Claude Code loaded a mod (a module whose hooks handle events such as `tool.call`) and show which events it handles. The example mod lives in `./first-mod`.

**1. Start Claude Code with a debug log.** In your shell, `--debug` writes a log, and `--debug-file <path>` writes one to a location you pick. Choosing the path is convenient here because the next step needs it:

```bash
claude --debug-file ./mod-debug.log --plugin-dir ./first-mod
```

**2. Follow the file from a second terminal.** Leave the session running, and filter the growing log for the mod's name:

```bash
tail -f ./mod-debug.log | grep first-mod
```

**3. Find the load line.** Every mod that loaded gets a line with its name and a list of the events it handles:

```text
hooks module first-mod@inline loaded (worker, environment 2, tier user); events: session.start,tool.call,command.run,ui.render
```

**4. Read the name.** The directory is `first-mod`, yet the log says `first-mod@inline`. Claude Code adds the `@inline` suffix to a mod that was loaded with `--plugin-dir`. The `grep first-mod` filter still matches, since the suffix comes after the name.

**5. Read the events.** The text after `events:` shows that this mod handles `session.start`, `tool.call`, `command.run` and `ui.render`. Compare the list with the hooks you meant to write.

If no load line appears, run `claude plugin validate ./first-mod` in your shell. That command catches a bad manifest, or a module Claude Code can't read, without starting a session.